Among the plugins in the Claude plugin marketplace on claude.com, one is meant for people who handle Answering Service Care messages, on-call arrangements and balances. The company Answering Service Care made it, and the plugin carries that company's name: Answering Service Care. Plugin and maker therefore share one name, and the marketplace entry credits it with the line "Made by Answering Service Care".